**`name` and `description` under the `auto` policy (Claude Managed Agents)**

`name` and `description` are the parts of a custom tool's definition that the `auto` permission policy relies on in Claude Managed Agents. A description should therefore state what the tool changes. This definition spells out its effect:

```json
{
  "type": "custom",
  "name": "cancel_order",
  "description": "Cancel an order and remove it from the shipping queue.",
  "input_schema": {
    "type": "object",
    "properties": {
      "order_id": { "type": "string", "description": "Order to cancel" }
    },
    "required": ["order_id"]
  },
  "permission_policy": { "type": "auto" }
}
```

`auto` can return `ask`, in which case your client allows or denies the call.